**Moving a Java streaming call to the beta client**

Consider code that streams from the Claude API with `client.messages()` and collects the events in a `MessageAccumulator`, the Anthropic Java SDK helper that assembles the finished message. If that code switches to `client.beta().messages()`, the accumulator has to change along with the client path. The pairing is:

| Client path | Accumulator |
|---|---|
| `client.messages()` | `MessageAccumulator` |
| `client.beta().messages()` | `BetaMessageAccumulator` |

For beta streaming in Java, then, the final message is built with `BetaMessageAccumulator`.